An unclear sentence in an MCP (Model Context Protocol) proposal can be fixed only while changes are still allowed, so SDK maintainers are asked to start work at acceptance and report ambiguities and interoperability findings to the author, sponsor, relevant Working Groups, and Core Maintainers. A proposal can nonetheless become Final without SDK implementations. Both points belong to the implementation-after-acceptance rule in SEP-3398, the release cycle process accepted on 2026-10-14.